**Q: What's inside the CREparser Deal Review plugin?**

Two components, according to the "What's included" list on its Claude marketplace page. One is Creparser Deals, which connects to mcp.creparser.com. The other is deal-review, which covers the review of commercial real estate deal documents using the `cre_*` tools, meaning CREparser Deal Review's tools whose names begin with `cre_`. Its listed tasks include abstracting leases and loan agreements, reviewing rent rolls and tying them out against leases, and checking T12 operating statements. Both components are listed as parts of the single CREparser Deal Review plugin.